**Q: I don't assemble the `messages` array at all, since a framework handles it. Is the append-only rule on Claude Opus 5.6 something I need to look into?**

Yes. When a product such as the Claude Agent SDK manages conversation history for you, find out whether the prefix check affects that setup as part of moving to Claude Opus 5.6, rather than assuming either answer. The check works like this: when a thinking block is sent back to Claude Opus 5.6, the API confirms that the `system` prompt, `tools`, and messages before the block are the same as they were. A request that fails gets a "bound to a different conversation" 400 error by default.